**I assume I'd have to write some kind of query syntax to get numbers out of ChartMogul through Claude. True?**

That isn't how the listing presents it. ChartMogul's entry in the Claude marketplace says that analysis through its MCP server is done using natural language. It names eight areas that can be analyzed this way: MRR (monthly recurring revenue), ARR (annual recurring revenue), churn, retention, cohorts, subscriptions, revenue trends and customer activity. So a question about a revenue trend or about a cohort's retention is phrased in ordinary words, according to what the ChartMogul listing describes.